Org charts come back from Claude as vector markup inside the reply, and the developer of an HR diagram tool has begun writing a script to cut that markup out so eval reviewers can preview it.

With the full viewer of the `/claude-api hillclimb` report, that script is unnecessary. Fenced blocks tagged `html`, `svg` or `json` in an assistant turn's `content` get a "> Render" toggle automatically, and the runner writes nothing extra.

One exception applies, a rule of one slot per artifact. If a turn also carries an `attachments` list, the viewer suppresses the toggle for fenced blocks in that turn's text:

```json
{"role":"assistant","content":"...","attachments":[{"kind":"svg","ref":"v1/out/org_2.svg"}]}
```

Should he start saving charts from his Claude API app to disk, each goes into `attachments` once and the response text stays plain markup. The lite report renders neither form.